**Every time someone leaves our company, I click through the Claude Console to pull their access. We're on Claude Enterprise for one org and Console for another. Can any of this be automated?**

Offboarding is one of the common uses of the Admin API, along with onboarding, managing workspace access, and auditing API keys. It gives you programmatic control over what you now handle by hand in the Claude Console: organization members and their roles, invites, workspaces and their members, and API keys.

Both of your organization types are in scope, since the Admin API serves Claude Console and Claude Enterprise organizations. Be careful when you reuse instructions across the two, though. Most of the Admin API overview guidance applies only to Claude Console organizations, so confirm availability before assuming a step works for Enterprise.